**Q: I'm on Windows. I logged in with the `ant` CLI inside WSL, but my script launched from the Windows side doesn't pick up the login. Why?**

Your script has to run where you signed in. On Windows, Anthropic's `ant` CLI can be installed inside Windows Subsystem for Linux (WSL) with the curl command:

```bash
curl -fsSL https://platform.claude.com/install/ant.sh | sh
```

When you then run `ant auth login` inside WSL, your code must run inside WSL too in order to find that sign-in. Launch the script from your WSL shell, and the Anthropic SDK uses the signed-in credentials automatically, provided that `ANTHROPIC_API_KEY` isn't set.